Verifying `https://` routes against your own bundle of certificate authority (CA) certificates takes two actions in a Claude Enterprise MCP tunnel stack. First, the bundle must be present in the proxy's container: Docker Compose provides it as a bind mount, read-only, on the `mcp-proxy` service, and Helm provides it through the pair `gateway.extraVolumes` and `gateway.extraVolumeMounts`. Second, the proxy needs the bundle's path, which goes in `upstream.tls.ca_file`, a field that is unset by default.